**`enabled` under `claudeAiImport`**

The `enabled` setting under `claudeAiImport` turns on import in Claude Desktop on third-party (3P). With it, users can import three things: an export file from another device, a claude.ai data export, and earlier sessions on the device. Claude Desktop can't verify who made an export file, so it asks the user to confirm that the file is their own. If the user doesn't confirm, the app imports only the sessions, along with the projects and attached files that those sessions use.